**Managed settings delivered from more than one place**

Some organizations deliver Claude Code managed settings through several channels, such as a file alongside server-managed settings. When the goal is to keep dynamic workflows off in gateway sessions or to block LLM gateways, the admin should repeat the chosen key in each of those sources. For workflows that key is `disableWorkflows` (`true`). For gateways it is `allowedProviders` (`["anthropic"]`), which needs Claude Code v2.1.285 or later and also refuses cloud provider sessions.